Devendra, an IT administrator at a publishing house, keeps an Admin API key for his organization. Today he wants to look up how one automated identity belongs to a workspace, and he assumes the same key will cover it.

It will not. The Claude API endpoint Get Service Account Workspace Member (`GET /v1/organizations/workspaces/{workspace_id}/service_accounts/{service_account_id}`) does not take Admin API keys. It requires an OAuth access token with the `org:admin` scope, and that token has two possible origins. The first is a login command that requests the scope:

```bash
ant auth login --scope org:admin
```

The second is a workload identity federation (WIF) rule. Devendra can obtain the token by either route and send it with the request, but he cannot substitute his Admin API key for it.